The `event_deltas` parameter turns on event previews for a stream connection in Claude Managed Agents (beta). It works on session-level streams and on per-thread streams. A connection that opts in receives `event_start` and `event_delta` events while an event is being generated, and the server never saves them to the session's event history. Spelling depends on the client:

- curl: `event_deltas[]`
- CLI: `--event-delta`
- Java and PHP SDKs: `eventDeltas`
- C# and Go SDKs: `EventDeltas`